**`/usage` and `/cost` in Cowork tasks**

The `/usage` and `/cost` commands were added to Cowork tasks in Claude Desktop v1.24012.0, released on 2026-07-21. They brought up an inline card with two kinds of information: the user's plan limits and the usage of the current session. Showing the card sent nothing to the model.

```
/usage
/cost
```